Users of a database-schema design tool complain about slow answers. The developer, who runs it on Claude Opus 4.6, finds that responses spend many tokens reasoning, often weighing the same two table layouts back and forth before replying.

Claude Opus 4.6 sometimes thinks at great length, which drives up thinking tokens and delays the response. Two remedies exist. Lowering the `effort` setting cuts overall thinking and token usage. Alternatively, explicit instructions can constrain the reasoning, as in this sample prompt:

```text
When you're deciding how to approach a problem, choose an approach and commit to it.
Avoid revisiting decisions unless you encounter new information that directly
contradicts your reasoning. If you're weighing two approaches, pick one and see it
through. You can always course-correct later if the chosen approach fails.
```

The prompt suits the schema tool's symptom, since it addresses repeated reconsideration directly while leaving room to change course later.